Zoho Books, when connected to the month-end-prep skill in Anthropic's Small Business plugin, supplies invoices, expenses, purchase orders, customer payments, and bank and cash balances with an uncategorised count per account. It has three gaps: no bill object, no bank-transaction feed and no report endpoints. The profit and loss statement (P&L) and the bank statement therefore come as exports. The skill maps this ledger in `zoho-books-reconcile.md`.